Lukas works in Claude Code's Accept Edits mode so that routine file changes go through without interrupting him. He was puzzled that he still got permission prompts for simple file commands whenever something stood in front of them, such as a locale variable or a time limit.

Claude Code 2.1.97 (April 8, 2026) improved Accept Edits mode for exactly these commands. It began auto-approving filesystem commands that are prefixed with safe environment variables or process wrappers. The release gave two examples:

```bash
LANG=C rm foo
timeout 5 mkdir out
```

In the first, `LANG=C` is an environment variable prefix; in the second, `timeout 5` is a process wrapper. The improvement covers safe prefixes, not every prefix. Lukas should also note that the first example deletes a file and is approved automatically. He gets the behavior by running 2.1.97 or later in Accept Edits mode.